**My agent run in the re:Invent 2025 coding demo went sideways and I'd love to just start over from nothing. Is there a clean way, and what do I lose?**

Run `make reset`. In Anthropic's archived Long-Horizon Coding Agent Demo, that command wipes all agent state in five steps. It deletes the `agent-runtime` branch both locally and on the remote, which removes all generated code. It closes every open issue carrying the `agent-building` label, clears the demo's SSM parameters, and empties the S3 buckets for screenshots and previews. Finally, it invalidates the CloudFront caches so stale content is purged.

```bash
make reset
```

To trigger a fresh build afterward, create a new GitHub issue and add a reaction to it.